**Context window space used by Claude's standing instructions**

Claude's context window is filled differently by each kind of standing instruction. The system prompt, the user's instructions and memory take up room in every chat. A skill, which is a set of instructions for one kind of job, takes up little room until it is used. Files behave like skills in this respect, with one exception: files in a Claude project do not have this low cost, because Claude can read all of them in every chat.